**The definition body and a teammate's system prompt**

The body of a subagent definition reaches a Claude Code agent team teammate in one of two ways, depending on display mode. For an in-process teammate, Claude Code appends the body to its default system prompt as additional instructions. For a split-pane teammate, the body is used in place of the default system prompt. Teammates are separate Claude Code instances coordinated by a lead session. Agent teams are experimental, disabled by default, and enabled by setting `CLAUDE_CODE_EXPERIMENTAL_AGENT_TEAMS=1`.